**The DeepL Plugin for Claude: An Overview**

DeepL is a plugin in the Claude marketplace, found at claude.com/marketplace/plugins/deepl. Its listing opens with the summary "Translate text and documents across 100+ languages, with your preferred styles applied" and states that "DeepL brings high-accuracy translation into Claude." The accuracy claim is the listing's own description of the plugin.

Translation through the plugin covers two kinds of material: text and entire documents. Both can be translated across more than 100 languages, and the work happens from within a Claude chat.

The plugin also does more than move words between languages. A user can control formality and tone, and can have their writing rephrased or corrected. The listing groups these abilities with translation and says that all of them are available from chat.

A third part of the plugin concerns organizations that have set preferences for how they write. The listing names three kinds of preference: glossaries, style rules, and custom instructions. According to the listing, an organization's glossaries, style rules, and custom instructions are applied automatically. The stated result is that terminology and brand voice stay consistent in every language.

Taken together, the DeepL listing describes translation of text and documents, control and revision of writing, and automatic use of an organization's language preferences.